# Reading one request line by line: opting in to Claude's compaction beta in Python

The call below asks the Claude API to summarize a short exchange, using the Anthropic Python SDK and Claude Fable 5.1.

```python
import anthropic

client = anthropic.Anthropic()

summary = client.beta.messages.create(
    model="claude-fable-5-1",
    max_tokens=16000,
    betas=["compact-2026-09-04"],
    thinking={"type": "adaptive"},
    messages=[
        {"role": "user", "content": "Which trails suit a first overnight hike?"},
        {"role": "assistant", "content": "Pick a short loop with a water source."},
    ],
    compaction={"type": "summarize"},
)
if summary.stop_reason != "compaction":
    raise SystemExit(f"No summary: {summary.stop_reason}")
```

**`client.beta.messages.create`.** Compaction and preserved thinking belong to the Messages API. Every platform that offers the feature lists it there, marked Beta, and none lists it under another API.

**`betas=["compact-2026-09-04"]`.** This is the required beta header. Beta headers are the opt-in mechanism on Claude Platform: they give a request access to experimental features and new model capabilities that have not yet become part of the standard API.

**`model="claude-fable-5-1"`.** The header is not sufficient on its own, because the beta covers select models and each platform has its own list. Claude Platform on AWS, for instance, lists Claude Fable 5.2 and 5.1, Claude Opus 5.6 and 5.5, Claude Sonnet 5.6 and 5.5, and Claude Haiku 5.5. The model in this example is available both there and on the Claude API.

**`compaction={"type": "summarize"}`.** The API writes the summary. This matters on models with preserved thinking, which check earlier thinking blocks against the conversation that produced them: an API-written summary can leave the thinking in kept turns valid, whereas thinking kept after a summary written by your own code fails that prefix check.

**`stop_reason`.** Any value other than `"compaction"` is treated here as no summary.